The practice profile is a file in which a Claude for Legal plugin stores the user's playbook, which it learns through a setup interview. Each plugin writes its profile to this path, and every skill reads from it:

```
~/.claude/plugins/config/claude-for-legal/<plugin>/CLAUDE.md
```

Anthropic's QUICKSTART.md says that the profile belongs to the user, who can edit the file, re-run setup, or tell a skill to update it.